**Q: I'm adding sources for the `reg-feed-watcher` skill in anthropics/claude-for-legal, and a colleague says it ships with its own list of feeds, including non-US ones. True?**

Your colleague is right. The skill's directory, inside the regulatory-legal plugin, includes `references/source-catalog.md`. It is a curated catalog of RSS, JSON and HTML sources, organized into five categories: US federal, US state, EU/UK, international, and secondary/aggregator. The skill tells Claude to use the catalog in two situations. One is when new sources are being configured, which is your case. The other is when your watchlist, the list of regulators you follow, has coverage gaps, which the skill looks for in a coverage check before it pulls any feeds.